A directory of video-game mods has Claude catalog community upload pages. The developer notices that some pages carry invisible paragraphs in their markup, and that one download arrives with a full sentence as its file name.

With the Claude API's browser use tool, everything a page supplies is untrusted input. For page reads, build the output from what the page renders, either the accessibility tree or the visible text, and not from raw DOM source. That keeps hidden text from reaching Claude.

The odd file name shows a second route. The executor, which runs Claude's calls, reports browser status in a `browser_state` block, and pages supply values found there: tab titles, tab URLs, and each download's `url`, `path` and `error`. Treat those values as untrusted too, just like the body text of the page.